**`type` at the block level and `type` inside `source`**

`type` is a key that occurs twice in a Claude Messages API image block, and the nesting level decides its meaning. On the content block itself, `type` is `"image"`, which marks the block as a picture. Inside the nested `source` object, `type` names the source type, which is the delivery method: `base64`, `url` or `file`. This JSON block shows both levels for an image referenced by its address:

```json
{
  "type": "image",
  "source": {
    "type": "url",
    "url": "https://platform.claude.com/docs/images/vision-example.jpg"
  }
}
```